Your connector's test page, hosted on claude.ai, previews sign-up from your connector (Signing in with Claude beta) before any of your users see it. Each click of **Connect** or **Test again** there brings up Claude's dialog box with the **Continue with Claude** option. Using the page doesn't start a review by Anthropic. Go through it first, because after Anthropic turns the dialog box on for your listing, you can't limit it to testers.